# Visual Brand Materials with Claude

Claude can produce business cards, flyers and other marketing materials that follow a company's branding guidelines. Three abilities make this possible: Claude reads images, it processes design references, and it writes code. Together they let Claude generate visual materials quickly, as files that are ready to send to a printer or to edit.

The starting material can take several forms. Claude can work from an idea, a handwritten sketch or a brand document and turn it into custom assets and QR codes. Because it captures a preferred style across formats, a small card and a large storefront flyer can share one look.

A request for brand assets has two parts. The first is a statement of which materials are needed. The second is an upload of the brand or style guidelines, such as a style guide PDF. The guidelines are the required context for the task, since they are what allows Claude to match the exact visual identity.

A brand guidelines document records the details that keep designs consistent, and it can cover four areas:

| Area | What it specifies |
|---|---|
| Typography | Fonts, sizes and weights |
| Color palette | Hex codes and when to use each color |
| Spacing rules | Margins, padding and hierarchy |
| Aesthetic direction | Mood, style and design principles |

A hex code is a value such as #5F4738 that identifies one exact color. A café owner who uploads a guide listing that brown, along with a rule for where it belongs, gives Claude both the color and the instruction for applying it.